An `axt-verify` release is tied to specific log signing keys. Each build of this verifier for the Access Transparency transparency log (beta) includes one or more keys from Anthropic's published key fingerprints, so the tool never asks the API which key deserves trust. The consequence shows up at key rotation: when Anthropic moves to a new key, you install the release carrying that key on the switch date.